Where does a developer learn what an alias is for a Claude model, or how a pinned snapshot works? Questions like these come up when choosing which identifier to put in an application, whether that is `claude-opus-4-8` for Claude Opus 4.8 on the Claude API or `anthropic.claude-opus-4-8` for the same model on Amazon Bedrock. Claude Platform documents aliases, pinned snapshots and model IDs together under the heading "Model IDs and versioning" (https://platform.claude.com/docs/en/about-claude/models/model-ids-and-versions).